**Q: I've never made a GitHub App before. Could you walk me through what's involved, start to finish, in setting one up manually for the Claude Code Action?**

There are five steps in the manual setup that anthropics/claude-code-action documents for a custom GitHub App:

1. Create the new GitHub App.
2. Scroll down to "Private keys", click "Generate a private key", and download the `.pem` file. Keep that file secure.
3. Open the app's settings page, click "Install App", and select the repositories where you want to use Claude.
4. Add the app's credentials to your repository secrets.
5. Update your workflow so that it uses the custom app.

The private key from step 2 is needed again in step 4, where the contents of the `.pem` file become one of the secrets.